**Q: I'm new to this. We got a cease-and-desist letter in the mail. What's the first thing the ip-legal plugin does with it?**

Receive mode, started with `/ip-legal:cease-desist --receive`, is the part of the cease-desist skill in Anthropic's claude-for-legal repository that triages an incoming letter. Step 1 has Claude read it and extract the sender (entity, signer, any outside counsel), which of your entities or people received it, the delivery method and date, the asserted right, the sender's version of your conduct, the legal basis cited, the demand and any stated deadline, and the threats made.

Claude also records the tone as firm, soft or scorched-earth. The skill notes that a signature from counsel usually signals seriousness.